**Spotting an oversized skill before downloading**

*I'm writing an MCP host. Do I need to start downloading a skill to find out that it's too big?*

No download is needed when the skill's `resources` is an array. In SEP-2640, the MCP Skills Extension proposal (created 2026-04-23, status Final), that array is complete, listing every file with its `size` in bytes. Both per-skill limits can be checked from the skill entry alone, before retrieving a single file: count the entries against the limit of 512 resources, and sum the `size` values against 16 MiB (16,777,216 bytes). If your host declines a skill on this basis, it SHOULD tell the user why instead of failing silently on a later read.